An instructor preparing a workshop on customizing Claude heard about a plugin that puts moving backgrounds behind the chat. She needs to tell her students where to find it, what standing its developer has and which component they should look at.

The plugin is Theme Examples, and its Claude marketplace listing answers all three questions. Its category is Claude settings. Its developer tier is Verified, a label for plugins that come from developers whose identity Anthropic has verified. Under "What's included", the listing shows one item, a hook named `register.tsx`. Since Theme Examples is offered as an example plugin to read, copy and change, her handout can send students to the Claude settings category and point them at `register.tsx`.